**Post-incident note: a tag change that missed an upgraded claude.ai project**

**Summary.** A finance analyst asked for a new tag on a research team's project. An administrator set it through the project tag endpoints (beta, header `ce-project-tags-2026-10-09`) using the ID stored in an old spreadsheet. The request succeeded, yet the team's new work did not carry the tag.

**Cause.** The team had upgraded its classic project. An upgrade archives the classic project and creates a second project in the new projects experience, with its own ID. The endpoints accept either ID, so using the old one was valid. However, a tag applied with the classic ID after the upgrade remains on the classic project and does not pass to the upgraded one, which is where new work runs.

**Why older tags looked fine.** An upgraded project normally receives the tags that the classic project had, which explained why the team's earlier tags were present. The exception is projects upgraded on or before November 30, 2026, whose tags might need to be added again.

**What the misplaced tag still covered.** Chats and sessions that began before the upgrade continue to count their usage under the classic project and its tags. The new tag therefore applied to that older usage rather than to the team's current work.

**Actions.**

1. Set the tag again with the upgraded project's ID.
2. Keep the classic ID in the spreadsheet, marked as covering chats and sessions started before the upgrade.
3. Before tagging an archived classic project, check whether it was archived by an upgrade.
4. Confirm the tags on every project upgraded on or before November 30, 2026.